**What traditional ML moderation demands, and how Claude compares**

Traditional machine learning (ML) methods for content moderation require significant engineering resources, ML expertise and infrastructure spending. Human moderation systems cost even more than that. Claude offers a third path: a sophisticated moderation system can be operational in significantly less time and at a much lower cost. Wanting a cost-effective, rapid implementation is therefore one indicator for choosing an LLM such as Claude.